Someone researching patents may begin with a description in everyday words, or may already have a patent number in hand. Both starting points work as search queries in the Clerq MCP, a patent retrieval and analysis plugin found in the Claude marketplace, since it supports searching by natural language as well as by patent number.